**Shortest correct Ruby snippet for sending a local PDF to Anthropic's file storage?**

Load the `pathname` library, wrap a `Pathname` in `Anthropic::FilePart` together with the content type, and pass that as the `file:` argument of `client.files.upload`:

```ruby
require "pathname"

file = client.files.upload(
  file: Anthropic::FilePart.new(Pathname("report.pdf"), content_type: "application/pdf")
)
```

Here `client` is your Anthropic Ruby SDK client, and `client.files` is the Files API. It is out of beta and takes no beta header, but it needs SDK version 1.64.0 or later. Don't shorten the snippet by dropping `Pathname`: a plain `String` is uploaded as the file's contents rather than opened as a path. After the call, `file.id` holds the ID for referencing the PDF in a Claude request.